Once Claude Code's sandbox isolates Bash commands from your filesystem and network, you may want fewer permission prompts for them. Auto-allow mode does that, letting most sandboxed commands run without asking. It has limits: anything unable to run in the sandbox is still handled by the regular permission flow, and `CLAUDE_CODE_SUBPROCESS_ENV_SCRUB` switches the mode off. You get auto-allow mode by setting the Boolean key `sandbox.autoAllowBashIfSandboxed` to `true` in a user, project, local, or managed settings file.

```json
{ "sandbox": { "enabled": true, "autoAllowBashIfSandboxed": true } }
```